**Three hosts run our Claude Enterprise MCP tunnel on Docker Compose. I rebuilt both images to trust the forward proxy's CA. Do I edit the image lines in `docker-compose.yaml`?**

The change goes in `.env`. `PROXY_IMAGE` holds your `tunnel-gateway` build (the image that runs the setup component and `mcp-proxy`), and `TUNNEL_CLIENT_IMAGE` holds your `tunnel-client` build. Write each value as `<repository>@<digest>`, using the digest of the image you pushed:

```
PROXY_IMAGE=registry.example.corp/tunnel-gateway@<digest>
TUNNEL_CLIENT_IMAGE=registry.example.corp/tunnel-client@<digest>
```

Set a variable for each image that you built for the forward proxy. Since the images now live in your own registry, sign in to that registry on every host, which in your case means all three.